# Questions about shared and differing fields in Claude Messages API tool entries

**Does every entry in the `tools` array have a `name`?** No. Web search is declared with `type: "web_search_20250305"` and `name: "web_search"`, and web fetch with `type: "web_fetch_20250910"` and `name: "web_fetch"`. The computer toolset, `computer_toolset_20260801`, is a single entry that declares the computer tool family and carries no `name`.

**How is the computer toolset adjusted?** Its `configs` object holds overrides for individual members, keyed by member name. Among the keys are `zoom`, `wait`, `triple_click`, `scroll`, `screenshot`, `right_click`, `mouse_move` and `middle_click`. Any of them may be omitted or null.

**Which options do the text editor and web tools have in common?** The optional fields `allowed_callers`, `cache_control`, `defer_loading` and `strict` appear on `text_editor_20250124`, `text_editor_20250429`, `text_editor_20250728`, `web_search_20250305` and `web_fetch_20250910`. The three text editor versions also take `input_examples`, an array of maps. On them, `defer_loading` and `strict` are booleans.

**What may `allowed_callers` contain?** On those five tools it is an array limited to `"direct"`, `"code_execution_20250825"`, `"code_execution_20260120"` and `"code_execution_20260521"`.

```json
{
  "type": "web_search_20250305",
  "name": "web_search",
  "allowed_callers": ["direct", "code_execution_20260120"]
}
```

**Where do web search and web fetch differ?** Both add `allowed_domains`, `blocked_domains` and `max_uses` to the common fields. Beyond those, `web_search_20250305` has `user_location`, while `web_fetch_20250910` has `citations`, `max_content_tokens` and `url_sources`.